**Writing tests for our PHP wrapper around Claude. What return values from `$message->parsedOutput()` do I need to cover?**

Cover three. When you use structured outputs with the Claude PHP SDK, passing a `StructuredOutputModel` class as the format, `parsedOutput()` can return:

- a typed instance of your class, when parsing succeeds;
- `null`, when parsing fails;
- an error array, also when parsing fails.

Since two of those are not your class, narrow the type with `instanceof` before touching any field:

```php
$contact = $message->parsedOutput();
if ($contact instanceof ContactInfo) {
    var_dump($contact->email);
} else {
    // null or an error array
}
```

Here `ContactInfo` is the class passed as `outputConfig: ['format' => ContactInfo::class]`, with a `public string $email` property. One `instanceof` check sends both failure values to the `else` branch.